**Slack's own workspace and channel IDs in the Claude Tag API**

Slack's own workspace ID, as used in the Claude Tag API (beta, Claude Enterprise only), starts with `T`, or with `E` when it identifies an Enterprise Grid. It is the same value as the team ID, since Slack's API uses the word team for a workspace. Slack's own channel ID starts with `C` or `G`. A Claude Platform workspace ID, which has the prefix `wrkspc_`, is a different thing and has no relation to a Slack workspace ID.